Every Monday, Omar looks at the open deals of his cybersecurity reseller team and suspects that some have gone quiet without anyone noticing. He wants to know how healthy the list is, where the dangers lie, and what the team should do over the coming days.

In the Sales plugin for Claude, found in the Claude marketplace, the command that addresses this is `/pipeline-review`. A pipeline is the set of deals in progress, and the command does three things with it. It analyzes pipeline health, it flags risks like stale deals, and it produces a weekly action plan. Omar can run it standalone by uploading a CSV or describing his situation, or he can connect his CRM for richer context. The quiet deals he worries about are the kind of risk that the command flags.